An astronomy club's volunteer programmer has built an agent that drafts observing schedules. Before the first real run, he hunts for a switch that would let him replay the agent's steps afterward, worried that he must enable it in advance.

No such switch is needed. The session viewer for Claude Managed Agents is always on. It is the Claude Console tool for inspecting what an agent did in a session without writing code, and Developers and Admins open it from `platform.claude.com/sessions`.

The viewer has beta status on every model that Managed Agents supports, such as `claude-opus-5-6` and `claude-haiku-5-5`, and that holds on both the Claude API and Claude Platform on AWS. What his code does have to send is the beta header that Managed Agents requires, with this value:

```
managed-agents-2026-04-01
```